**Q: Budget models in Sheets with Claude: which Automations.app skill?**

Use google-sheets-budget-forecasting. It is part of the Google Sheets Skills - Automations.app plugin in the Claude marketplace, and its listed purpose is to "Build transparent Google Sheets forecasting, budget pacing, and scenario models." That gives it three kinds of model to work on inside Google Sheets: forecasts, budget pacing and scenarios. The listing describes all three as transparent. This skill corresponds to the "forecasts" item in the plugin's summary of its 12 Google Sheets skills.